**`cache_control` on a `compaction` block**

`cache_control` is the prompt caching field that places a cache breakpoint, and it can be set on a `compaction` block. That block is the signed conversation summary returned by on-demand compaction, a Claude Messages API beta that requires the `compact-2026-09-04` header on the summary request and on every later request carrying the block. The block goes first in `messages`, replacing the messages it summarizes. When `cache_control` is on it, the breakpoint lands after the summary.